Two people test Rafael's meeting-scheduling server, built on the Model Context Protocol (MCP). One sees the duration box already showing 30; the other, using a different client application, sees it empty. Rafael suspects a bug in his server.

The difference is expected. His form is an elicitation request, by which a tool asks for information on demand, and 30 is the schema's `default`:

```typescript
duration: { type: "integer", title: "Minutes", default: 30 }
```

Under SEP-1034 (created 2025-07-22, status Final), clients that support defaults SHOULD pre-populate form fields, while clients that don't support them MAY ignore the field entirely. A client that doesn't understand defaults simply ignores them, so each client can adopt support at its own pace. Rafael can keep sending the value without waiting for every client to catch up. For authoritative requirements he consults the current MCP specification, since SEP-1034 is a historical record.